**Three checks when a plugin path variable stays unresolved**

A Claude Code command that should point at its plugin's directory sometimes leaves the variable unexpanded. Three things need checking: whether the command was actually loaded from a plugin, whether bash execution is permitted, and whether the variable is written precisely, with the dollar sign and braces, as `${CLAUDE_PLUGIN_ROOT}`. This checklist appears under "Variable not expanding" in `plugin-features-reference.md`, part of the command-development skill of the plugin-dev plugin in Anthropic's anthropics/claude-plugins-official repository.